**Detecting a failed skill prompt in scripts that call Claude Code**

A script that runs Claude Code and looks at the exit code can tell when a skill or custom command failed to build its prompt, such as after its shell command failed. Before December 11, 2026 that case returned 0. Version 2.1.346 changed the result to status 1. The change was made for text output and JSON output of `claude -p`.